**Is `read_timeout_seconds` on `ClientSession` worth setting, or just boilerplate?**

*I was going to strip it from my Python worker to keep things minimal. The worker serves MCP tools to a Claude managed agent from our self-hosted sandbox.*

Keep it. In Claude Managed Agents (beta), a worker serving MCP tools wrapped as custom tools forwards each allowed call to your MCP server. A read timeout on the MCP client turns a hung tool call into an error result instead of a stalled call. This fragment goes inside the worker's async function:

```python
from datetime import timedelta
from mcp import ClientSession
from mcp.client.streamable_http import streamable_http_client

async with (
    streamable_http_client("http://mcp.internal.example.com:8000/mcp") as (read, write, _),
    ClientSession(read, write, read_timeout_seconds=timedelta(seconds=60)) as mcp_session,
):
    await mcp_session.initialize()
```

The value is a `timedelta`, set to 60 seconds here.